**Working in RelativityOne from Claude**

Someone who wants to stand up matters, manage workspaces, govern access or analyze usage in RelativityOne through Claude can use a plugin offered for those tasks in the Claude marketplace. Carrying the tagline "Organize Data. Discover the Truth. Act on It.", that plugin is named Relativity. Its page, found at claude.com/marketplace/plugins/relativity, has an "Add to Claude" link for adding it.